**Q: Hi! First migration for me. I'm taking a long-running chat app from Claude Sonnet 4 to Claude Sonnet 5.6, and a teammate said to "update the stop reasons" for very long conversations. What did she mean?**

A stop reason is the value that tells your code why a response ended, such as `end_turn` or `tool_use`. Your teammate means `model_context_window_exceeded`. Claude Sonnet 5.6 stops with that value when a response fills the context window.

Code written for Claude Sonnet 4 needs it added, so find the place where your app handles stop reasons and give `model_context_window_exceeded` its own case. That lets the app tell a response that stopped at the context window limit from one that ended with `end_turn`.